Exporting to your own archive becomes necessary in a Compliance API integration when your horizon is longer than the retention. For Activity Feed pages and local session transcripts (sessions on users' machines), the trigger is a legal-hold or audit horizon above 6 years, and the export happens as you ingest the data. For chat and file content, the trigger is an eDiscovery horizon longer than the organization's claude.ai content-retention policy, and the export must precede the expiry of the retention window.